Two calculator functions are wrapped as tools, Claude is configured, and Dmitri, a hobbyist building a homework helper, is stuck on the last step: what ties them together, and where does the final reply end up?

The piece he needs is LlamaIndex's `ReActAgent`, as shown in the Claude Cookbook's ReAct agent tutorial from March 2024. In Python, with `llm` set to `Anthropic(model="claude-opus-5-5")` and the two tools made by `FunctionTool.from_defaults`:

```python
from llama_index.core.agent import ReActAgent

agent = ReActAgent.from_tools([multiply_tool, add_tool], llm=llm, verbose=True)
response = agent.chat("What is 20+(2*4)? Calculate step by step ")
print(response.response)
```

`from_tools` receives the list of tools and the model. A question goes in through `agent.chat`, and the finished answer text sits in `response.response`, which Dmitri can display in his app.